**When one regulated team needs Claude content deleted sooner**

Sometimes a single regulated function requires conversation content to be deleted earlier than other units would prefer. In Claude Enterprise, meeting that requirement shortens the period for all members, including teams that wanted to hold on to their chats and projects longer. Those teams should be told plainly about the trade-off. The cause is the scope of the data retention setting: it is organization-wide, so the regulated function's shorter number becomes the organization's number.